**Replies appear that nobody asked for**

Nadia's team dashboard displays every final answer from their agent. Now and then a new answer appears while no one has typed anything, and she wants to know where these come from.

The TypeScript Agent SDK marks them. `SDKResultMessage`, the final result message, has an `origin` field describing the user message that triggered it, and some results carry `origin: { kind: "task-notification" }`. They include synthetic follow-up turns that the SDK injects, such as one for a background task that has finished. They also include cloud scheduled tasks whose trigger fired and server-verified messages from your other sessions; each of those two arrives with a `subkind` as well.

```typescript
// inside the loop over query() messages
if (message.type === "result" && message.origin?.kind === "task-notification") {
  console.log("Task notification result:", message.origin);
}
```

Logging the whole `origin` object lets Nadia see which sort of event produced each unexpected entry.